**Q: I click the thumbs up and thumbs down buttons a lot in Claude for Work, and I've sent in a couple of bug reports. I assumed that stuff follows the same 30-day cleanup as a deleted chat. Does it?**

No, feedback has its own retention period, and it is much longer. When a user of an Anthropic commercial product provides feedback, for example by using the thumbs up/down button or by sending a bug report, Anthropic retains the data associated with that submission for 5 years. The 30-day figure you have in mind describes something else: a conversation that you delete in a product like Claude for Work is removed from back-end storage within 30 days.